**The compiler rejects my `ThreadCreateParams` in C# because `Messages` isn't set. I haven't said anything to Claude yet, so what goes there?**

An empty list works. In the C# SDK (`Anthropic` 13.2.0 or later), `Messages` is a required property of `ThreadCreateParams`, so set it even before the conversation begins. The helper wraps message threads, a beta Messages API feature that keeps a conversation on the server briefly so that later requests carry only new messages.

```csharp
using Anthropic.Helpers.Beta;

var thread = client.Beta.Messages.Thread(new ThreadCreateParams { ..., Messages = [] });
var reply = await thread.Send(...);
```

The `...` marks your own values. `Thread` is an extension method that lives in `Anthropic.Helpers.Beta`, and each turn goes out through `await thread.Send(...)`. The helper adds the `message-threads-2026-08-12` beta header for you.